Write permission to the secret store was removed by mistake at a moving-company quote service. A renewal of one mover's Claude credentials succeeded, but the new values couldn't be saved, and the developer considers rerunning the renewal.

Rerunning would send a refresh token that `auth.claude.com` has already replaced. Anthropic's refresh sample for Linked billing in Claude Platform OAuth (a Beta Service) avoids that: when only the write fails, it tries the write again and doesn't refresh again. If `refresh_connection()` then fails with `RefreshOnHoldError`, the error's `new_tokens` holds the tokens to store. The name is `newTokens` in TypeScript, Java and PHP, and `NewTokens` in C# and Go.

In Python, once the store accepts writes, the service saves them with `save_tokens()`, the function that the developer writes for the store:

```python
def store_unsaved(connection_id: str, error: RefreshOnHoldError) -> None:
    if error.new_tokens is not None:
        save_tokens(connection_id, error.new_tokens)
```